Kwame administers a mixed set of Mac, Linux and Windows workstations. Several engineers suspect that a leftover key is making Claude Code bill an API account rather than their Claude subscriptions, and he wants to look at each machine's environment himself.

The variable to inspect is `ANTHROPIC_API_KEY`, which Claude Code prioritizes over a subscription login. He prints it from a regular terminal, outside of Claude Code, with the command that matches the shell.

On macOS or Linux:

```bash
echo $ANTHROPIC_API_KEY
```

In Windows CMD:

```cmd
echo %ANTHROPIC_API_KEY%
```

In Windows PowerShell:

```powershell
echo $env:ANTHROPIC_API_KEY
```

If a key is printed, the variable is set, and Claude Code usage from that environment is charged at API pay-as-you-go rates to the account tied to the key. Inside Claude Code, `/status` offers a complementary check by reporting the active authentication method.